Cowork's OpenTelemetry logging, together with Claude Code monitoring, differs from the Compliance API in how data arrives and where it sits. The two telemetry features send events as activity occurs, with token, cost, and host metadata included, and the destination is a collector operated by your organization. The Compliance API streams nothing to that collector. Anthropic retains a transcript for each session, and a Claude Enterprise organization requests it with a Compliance Access Key when it is needed.